**Who makes the Borders plugin, and is it one of the verified ones on the Claude marketplace?**

Borders is made by system operator, which is the maker name shown on its listing in the Claude marketplace on claude.com. And yes, the listing carries the "Anthropic verified" mark. The plugin's page is at `https://claude.com/marketplace/plugins/borders`, where the maker credit reads "Made by system operator" and the verified label appears beside the plugin's one-line description of border and airport waits. Those two details are separate items on the page: system operator is named as the maker of Borders, and "Anthropic verified" is a label attached to the listing.